Per-conversation model choice is the recommended pattern on the Claude API: the model is picked for a conversation and is not changed within it. Different kinds of traffic can still run on different Claude models. When something needs adjusting partway through a conversation, the setting to change is effort, which controls how many tokens the model spends on thinking, text and tool calls.